**Q: Claude Code says `Could not load the default credentials`. Is that my Claude sign-in code being rejected?**

No. That message concerns cloud provider credentials: the ones for Amazon Bedrock, Google Cloud's Agent Platform or Microsoft Foundry. Four messages fall in this group:

- `Could not load the default credentials`
- `Could not load credentials from any providers`
- `ChainedTokenCredential authentication failed`
- `CredentialUnavailableError`

For any of them, troubleshoot the credentials for whichever of those three platforms you use with Claude Code. A rejected sign-in code reads differently, as `That code wasn't accepted`, and is fixed by signing in again and pasting the new code.